A youth program leader wants teenagers to rehearse asking funders for money, with someone who pushes back the way a real funder would.

Kindora received this kind of request from Briana Baker, a founder in one of its accelerator cohorts, who wanted to teach young people fundraising pitches. That evening co-founder Justin Steele sat down with Claude Code at 9 PM. By 1:30 AM he had a working interactive voice tool.

The tool acts as a program officer and asks challenging questions. It then uses Claude to analyze the transcript against a nonprofit sales training curriculum. When Steele tested it, it pushed back on his nonprofit being early-stage, asked about impact measurement, and flagged where he had waited too long to lean into storytelling. According to Anthropic's case study, it was ready to use when he showed the cohort the next morning.